An intern at an events company inherits an iOS app that hosts workshops through embedded Zoom meetings. He is asked to make the screen react whenever Zoom's AI assistant becomes active or its abilities change mid-session.

On iOS, the Zoom Meeting SDK delivers these AI Companion events to a delegate. The AI Companion reference in the partner-built Zoom plugin for Claude (Anthropic's knowledge-work-plugins repository) shows a class that implements `MobileRTCMeetingServiceDelegate` with two methods. `onAICompanionActiveChanged(_ isActive: Bool)` receives the active state as a Boolean. `onAICompanionFeaturesChanged()` has no parameters and is used to refresh the available features.

```swift
class MeetingDelegate: NSObject, MobileRTCMeetingServiceDelegate {
    func onAICompanionActiveChanged(_ isActive: Bool) {
        print("AI Companion active: \(isActive)")
    }

    func onAICompanionFeaturesChanged() {
        // Refresh available features
    }
}
```

The list of features comes from the AI Companion controller's `getAvailableFeatures()` method, so that is the call he makes when refreshing.